**How to create and maintain Zoho Books records from a Claude chat**

The Zoho Books plugin in the Claude marketplace can write to an account as well as read from it. Its listing describes three kinds of change, and each starts with a message in the chat.

1. **Get the underlying records in order.** Ask Claude to add, update, or delete customers, vendors, items, or taxes. When the same change affects many records, put it in one request, since the plugin supports changes across many records at once. A request might add a new customer, or update a group of items together.

2. **Create the transaction.** Share the details in the chat and say which document is wanted. Four types are available: invoices, quotes, sales orders, and purchase orders. Together they cover both sales and purchase transactions.

3. **Review before sending.** Open the new document in Zoho Books and check it there. The listing places this review after Claude creates the transaction and before the user sends it.

4. **Record the money as it moves.** When customers pay or costs are incurred, list several customer payments or several expenses in one request. The listing states that Claude records each payment against the right invoice.

Two of these steps, record upkeep and payment or expense entry, are the ones that the listing explicitly describes as handling multiple entries in a single request.